Kenji is a junior developer wiring a "Talk to us" button into a museum's iPhone app. He has all the pieces but is unsure which call belongs first.

For Zoom Contact Center on iOS, the preflight runbook in the partner-built Zoom plugin (anthropics/knowledge-work-plugins) gives this lifecycle order:

1. Initialize the SDK context early.
2. Get the channel service and register listeners/delegates before taking actions.
3. Authenticate or log in where required.
4. Start or fetch the channel UI and handle engagement status transitions.

Listeners and delegates are the objects that receive callbacks from the SDK. The runbook's decision tree shows what a wrong order can cause: a missing init/listener sequence can keep the UI from opening, and a listener registered too late leads to missing events. Kenji makes sure that steps one and two, plus login where required, are done before his button starts the channel UI.